**Q: Which habits does the Agent SDK Development Plugin recommend for Claude Agent SDK apps?**

Its README lists six best practices:

- Always use the latest SDK version, which the `/new-sdk-app` command checks for and installs.
- Run the verifier agent (`agent-sdk-verifier-py` or `agent-sdk-verifier-ts`) before deploying to production.
- Keep API keys secure by never committing `.env` files or hardcoding keys.
- Follow the SDK documentation, since the verifier agents check against official patterns.
- Type check TypeScript projects regularly.
- Create test cases for your agent's functionality.

The recommended type check command is:

```bash
npx tsc --noEmit
```